**What can a Skill reach when I run it from my terminal?**

*A teammate added a Skill under `.claude/skills/` in our project. If Claude Code uses it on my machine, can its scripts talk to outside hosts?*

They can. In Claude Code, an Agent Skill has full network access, which means the same access as any other program on your computer. Whatever your machine's other programs can connect to, the Skill can connect to as well. Read through a Skill's `SKILL.md` and bundled scripts for unexpected network calls if you don't know where it came from, because content fetched from external URLs might carry malicious instructions. Other surfaces differ: Skills on the Claude API have no network access, and on claude.ai access depends on user or admin settings.